A 3,000-character block of text does not fit everywhere on an agent in the Claude Managed Agents beta. It is too long for a `metadata` value, which is capped at 512 characters (keys are capped at 64, and an agent gets 16 pairs at most). It also exceeds the 2048 characters allowed in the optional `description`. If the text consists of instructions for the agent, it fits easily in the system prompt, which accepts up to 100,000 characters. That prompt is the optional top-level `system` string of CreateAgent.